The dsar-response skill in Anthropic's privacy-legal plugin requires research before proceeding on a Data Subject Access Request (DSAR). For each right invoked, Claude is told to identify whose law applies (GDPR, UK GDPR, CCPA/CPRA, other US state privacy laws or sectoral regimes) and to cite the controlling statute or regulation with pinpoint references: the specific article or section, the scope of the right and any carve-outs. Claude must also note effective dates, and it must flag uncertainty and escalate for attorney verification instead of stating a rule it has not confirmed.